A colleague told me unbuffered tool-input streaming only exists in Claude's Python and TypeScript SDKs. We ship PHP and C#. True?

Your colleague is mistaken. The Go, Java, Ruby, C# and PHP Claude SDKs all expose eager input streaming, the per-tool setting that makes the Claude API send input fragments as they are generated. It is a field on the tool param type, and its spelling varies by language. You will see `EagerInputStreaming`, `.eagerInputStreaming(true)`, `'eagerInputStreaming' => true` and `eager_input_streaming:`. A Ruby `BaseTool` subclass sets it differently:

```ruby
tool_options eager_input_streaming: true
```

Set it on user-defined tools in streamed requests only; it is not a valid field on server tools. For your PHP code, note that `BetaRunnableTool` passes `run` whatever was parsed, so validate inside `run` or leave the setting off for that tool.